**What lives on the device and what lives in the portal: Claude Desktop with Claude for Government**

A fresh install of Claude Desktop connects to claude.ai. An agency points it at Claude for Government by giving each device one setting, the bootstrap address, which tells the app where to reach the service. In a fleet rollout, a device management system such as Intune, Configuration Manager, or Jamf delivers that address as a configuration profile, and on managed devices the profile also hides the claude.ai sign-in option.

Everything else that governs the app is set on the tenant and organization configuration pages of the Claude for Government portal. That includes the available products and features, connectors, usage limits, and a banner message. When an administrator edits one of these settings in the portal, nothing has to be pushed to devices, because Claude Desktop asks Claude for Government for changes by itself.

The app makes that request on two occasions. It checks at each launch, and it checks periodically, about every 10 minutes. Claude Desktop versions earlier than 1.46388.1 use a longer interval of about 30 minutes for the periodic check.

Model access is also kept off the device. It is controlled through seat tiers in Claude for Government, and each user needs a seat tier with at least one model enabled. An administrator who wants to change which models a person can use therefore works with seat tiers and leaves the device's configuration profile as it is.